Tomasz is founding a scheduling product, and each customer will connect their own Zoom account to it. He needs to know how customers grant access and how to keep that access alive.

For a SaaS app serving other Zoom users, the Zoom plugin's `zoom-oauth` skill (partner-built, in Anthropic's knowledge-work-plugins repository) points to User OAuth, the three-legged flow with grant type `authorization_code`, in which users authorize the app. Tokens are per user, so they belong in a persistent database. The skill's production pattern, `examples/user-oauth-mysql.md`, stores them in MySQL with encryption.

Access tokens expire after 1 hour, so the skill pairs that storage with the automatic refresh middleware in `examples/token-refresh.md`. It warns that each refresh returns a new refresh token and invalidates the old one, which means Tomasz's code must save the new token every time.